Four situations make a local session (one run on a user's machine) unreadable through the Claude Compliance API: zero data retention applies to it, all its activity has outlived the retention period of the organization that ran it, it never existed, or it lies outside the organizations the key can read, such as under a different parent organization. Neither `GET /v1/compliance/apps/sessions/local/{session_id}/messages` nor `GET /v1/compliance/apps/sessions/local/{session_id}` distinguishes them. Both return a 404 `not_found_error` reading `Local session not found.`